**Membership in the default workspace without an explicit add**

A service account that was never explicitly added to the default workspace still yields a record when you look up its membership there through the Claude API. That record is the implicit membership, and it is flagged with `implicit: true`. Once an explicit membership exists, the lookup gives back that one instead, showing the role that was assigned to it. This default-workspace behavior comes from Get Service Account Workspace Member, the beta endpoint at `GET /v1/organizations/workspaces/{workspace_id}/service_accounts/{service_account_id}`.